The source type `"scim"` marks an RBAC Group that was provisioned by an identity provider. Such a group cannot be deleted via the Claude API while a directory is connected. The restriction applies to the beta Delete RBAC Group endpoint, `DELETE /v1/organizations/rbac_groups/{rbac_group_id}`, which belongs to the RBAC Groups API that only Claude Enterprise organizations can use.